To check whether recording has begun, a developer on an airline's crew-scheduling chatbot has been making small changes and waiting to see whether they show up as events. The chatbot runs in a Claude Console organization linked to a Claude Enterprise parent, and that organization has accepted the Enterprise Frontier Safeguards (EFS) and Enterprise Data Controls terms.

Two direct checks replace the guessing. In a browser, the Compliance page of the Claude Console (`platform.claude.com/data-controls/compliance`) shows the **Compliance API** toggle, which is locked on for such an organization. From a deployment script, the developer can call the Admin API's Get Compliance Settings endpoint and test one response field: `state.type` is `enabled` when the Compliance API is on.

The scripted check should use a new Console Admin API key (`sk-ant-admin01-...`), one created after the terms were accepted.